**Limits on server tools, MCP and programmatic calls**

Server tools, the MCP connector and programmatic tool calling share one support level with async tools in the Claude Messages API: supported with limits. They can be used alongside async tools, whose calls may keep running and return a result later. Their own calls, however, can't be async. A request may thus mix the two kinds, provided that async behavior is expected only from the async tools.